A product manager is told that her feature cleared the line of waiting changes an hour ago, yet the branch it was meant for hasn't moved. She asks the on-call engineer whether the queue lost it.

The correlation table in the On-Call Kit's fictional example merge-queue reference (Anthropic's anthropics/oncall-kit repository) describes this case. When the queue drains but the target branch doesn't advance, and the post-merge pipeline rather than the queue is failing, it usually means "the queue did its job; the stall is downstream".

The engineer therefore confirms that the post-merge pipeline is the part that is failing. If it is, the reference says to investigate the target branch's pipeline as its own incident. The row's provenance is "seen 1×: INC-130", a fictional incident ID from the kit's webshop-CI example.